**Q: What problems was Chronograph trying to fix before it brought in Claude?**

Anthropic's case study describes resource constraints common to growing SaaS companies. Chronograph, a private equity portfolio monitoring platform, had limited engineering capacity and competing product priorities. Its business data sat in separate systems such as HubSpot, Notion, Linear and internal databases, and teams couldn't efficiently get insights across those silos.

The effects differed by team. Customer success staff searched multiple systems by hand before client calls. Sales representatives spent dozens of hours each week on lead generation. Product and engineering teams depended on lengthy specification documents, which slowed development cycles. Chronograph later adopted Claude Enterprise.